**The advice ignored the plan my executor had already reasoned out. Why?**

*The approach was laid out in its thinking blocks, yet the advisor responded as though no plan existed.*

A likely cause is that the plan never got there. In Claude's advisor tool (beta), the advisor model is given the transcript of the executor (the model doing the task) as quoted context. That transcript includes your system prompt, the tool definitions, earlier turns and tool results, and the text that the executor has written so far in the current turn. Thinking blocks are not something you can count on the advisor seeing. A plan that exists only in the executor's thinking might not reach the advisor, whereas text written in the turn is part of what it reads.